When the timing of an agent's job is known in advance (every hour, every night, once a week), Claude Managed Agents (beta) can start the sessions itself. The developer describes the cadence as a recurring cron schedule, and the platform creates a fresh session for the agent at each firing, with no request needed at that moment. Nightly triage, hourly monitoring and weekly compliance scans all fit this pattern. The feature that does it is called a scheduled deployment.